A validation rule in a beekeeping-advice agent rejects any model outside a short approved list before the agent uses one experimental Claude Platform feature. The list was written in August 2026. Since then the developer has moved the rest of the product to Claude Opus 5.5, and the rule keeps blocking it.

The feature is Dreams, and its model support grew after the list was written. On October 1, 2026, Dreams added three supported models: Claude Opus 5.5 (`claude-opus-5-5`), Claude Fable 5.1, and Claude Sonnet 5.5 (`claude-sonnet-5-5`). The developer can add all three to the approved list, which lets the agent use Claude Opus 5.5 with Dreams as it does elsewhere.

The change concerned supported models only. Dreams was still a research preview on that date, so the project's notes should keep labeling it that way.